A graduate student named Tomás wants to start an agent project for his lab but does not want to face an empty folder. He would rather answer a few questions and have the project created from his answers.

The Agent SDK Dev plugin, listed on the Claude marketplace, has a command for this. Tomás runs:

```
/new-sdk-app
```

The command creates a new Claude Agent SDK project through interactive prompts. It asks for four things: the language choice, which is either TypeScript or Python, the project name, the agent type and the starting point. Since his lab already works in Python, Tomás would pick Python at the language prompt, give the project a name, and then answer the questions about agent type and starting point.